When the server of self-hosted Claude Managed Agents won't start after an upgrade from 0.16.0 or earlier, check its configured addresses for an `@` that follows the host. If the address is an `issuer_url`, ask your identity provider for one that lacks it. The encoded form `%40` is the fix in three other places: a credential profile's `base_url`, the AWS endpoint, and the server's `ANTHROPIC_BASE_URL`.